**How the Anthropic Terraform provider's REVIEW.md has breaks reported**

REVIEW.md in the anthropics/terraform-provider-anthropic repository instructs the reviewer to report every breaking change as a blocking finding at the highest severity available, "Important, fix before merge", and never as a nit, the label for a minor remark. Each break gets its own finding. Neither the version number nor how intentional the change looks alters this. The file defines just two exceptions, its allowed cases: an error moved from apply to plan, and a break that comes with a state migration, each subject to conditions.